`cache_control` placed on a block that changes with every request is a common mistake in Claude prompt caching. Consider static system context in blocks 1 through 5 and a block 6 holding a timestamp and the user message, with the marker on block 6. The timestamp alters the prefix hash each time, and the backward search through blocks 5 to 1 finds nothing because no entry was ever written there. Each request pays for a fresh cache write and never gets a read. Moving the marker to block 5 lets every subsequent request read the cached prefix.